Kofi runs infrastructure for a small robotics startup. He has just pointed the nightly test pipeline's sign-in rule at a different machine identity, and he wants proof of which one will now receive tokens.

The `target` object in the response from the Claude API's Update Federation Rule endpoint (`POST /v1/organizations/federation_rules/{federation_rule_id}`) shows it. A federation rule mints an OAuth access token for its target, which is currently always a service account. The example response has this form:

```json
{
  "service_account_id": "svac_01SDCCSbTxrXDpWc1phhtcfK",
  "type": "service_account",
  "service_account_name": "service_account_name"
}
```

The service account ID in the example starts with `svac_`, and a name sits beside it. Setting `target` replaces the entire object, and a service account that doesn't exist in the organization is rejected with a 400 error. Kofi authenticates with an OAuth access token carrying `org:admin`; Admin API keys are not accepted.